**`compact-2026-09-04`**

`compact-2026-09-04` is the Claude API beta for on-demand compaction. It gives an append-only form, meaning one that changes nothing already sent, for two schemes: background compaction and keep-tail compaction, which retains recent turns verbatim. This matters on models with preserved thinking, such as Claude Fable 5.1, where editing earlier turns invalidates the thinking after the edit. The beta is offered only on certain models and platforms, so check availability first; the Compaction and preserved thinking page names them.